# Following a PDF Request from Prompt to Answer with Claude's Web Fetch Tool

A PDF link in a user message is enough for Claude to read the document, provided the request includes the web fetch tool. This stable Claude Platform feature retrieves the full content of specified webpages and PDF documents and places that live material in Claude's context. The Python SDK call below sends such a request to the Messages API:

```python
client = anthropic.Anthropic()

response = client.messages.create(
    model="claude-opus-5-6",
    max_tokens=4096,
    messages=[
        {
            "role": "user",
            "content": "Read https://example.com/annual-report.pdf and list its main conclusions.",
        }
    ],
    tools=[{"type": "web_fetch_20260318", "name": "web_fetch"}],
)
print(response)
```

The first step belongs to the model. `claude-opus-5-6` weighs the prompt and the URLs available to it, then determines whether to fetch. Retrieval belongs to the API, which collects the full text content at the chosen URL. A PDF comes back as base64-encoded data and is processed just like a PDF attached directly to the request. The model then analyzes what arrived and answers, with citations as an optional part of the response.

Nothing in the code downloads a file, because web fetch is a server tool: the API performs the fetch while the request is in progress and inserts the result into the conversation. The application executes nothing for it and sends no `tool_result`.

One case changes the timing. If a single group of parallel tool calls contains both web fetch and a client tool (a tool that the application itself executes), the response arrives with `stop_reason: "tool_use"` while the fetch is still pending. The API carries out the fetch after it receives the client tool's `tool_result` blocks.